**Which Zoom web features does no browser offer?**

Joining with end-to-end encryption, abbreviated E2EE, and letting someone else remotely control a web participant are both unavailable in a browser. The reason given for the second is that browsers don't support being controlled this way. These are the two all-browser limitations of the Zoom Meeting SDK for Web, as recorded in `browser-support.md`, a reference file of the partner-built Zoom plugin for Claude, which is kept at `partner-built/zoom-plugin` in the GitHub repository `anthropics/knowledge-work-plugins`.